An institution that uses Canvas and wants Claude integrated with it through LTI (Learning Tools Interoperability) should look at the industry solution built for its sector, Claude for Education. The same offering has data controls that are compliant with FERPA, the Family Educational Rights and Privacy Act. Administrators get a deployment guide, and end users get FAQs.